**Keeping Claude Tag instructions in version control**

Farid's operations team stores the written guidance for its Claude Tag setup in a Git repository. He wants a deployment job to push the latest text and then read it back to confirm that it matches.

Update Bundle is the operation for this. Version 1.9.0 of the Anthropic TypeScript SDK, released on 2026-11-16, added Update Bundle, which sets a Claude Tag Bundle's instructions. The same release began returning `instructions` on the Bundle object. Farid's job calls Update Bundle with the text from the repository and compares that text with the `instructions` value on the Bundle. The Claude Tag endpoints themselves arrived in version 1.3.0 (2026-10-23) for Claude Enterprise organizations.

Version 1.9.0 also added source and error codes to the RBAC Role read endpoints, where RBAC stands for role-based access control.